**We don't have Claude Enterprise. I assumed any organization with an Admin API key could push default Claude Code managed settings. Is that right?**

No. The Claude Code Managed Settings API is limited to Claude Enterprise organizations, and that covers `POST /v1/organizations/claude_code/managed_settings/rbac_group_default`, the call that sets, replaces or clears the default Claude Code managed settings. Holding an Admin API key does not get an organization on another plan past that limit.

The API is also still in beta. An organization that is not enabled for the beta gets a `404` from this endpoint, and so does any request that omits the header `anthropic-beta: ce-claude-code-managed-settings-2026-10-06`.